**New to this: what do the method signatures and return values look like in a Python desktop driver for Claude?**

In the Claude Python SDK's beta computer toolset, each method takes a `BetaToolsetCallContext` and a typed input from `anthropic.types.beta`. `screenshot` returns base64 PNG data, and Claude's coordinates are pixel positions in that image. `cursor_position` returns x and y. Below, `self.display` is your own desktop wrapper.

```python
from anthropic.tools.computer import (
    BetaAbstractComputerToolset20260801,
    BetaComputerCursorPositionResult,
    BetaScreenshotResult,
    BetaToolsetCallContext,
)
from anthropic.types.beta import (
    BetaComputerCursorPositionInput,
    BetaComputerScreenshotInput,
)


class MyDesktop(BetaAbstractComputerToolset20260801):
    def __init__(self, display, **options):
        super().__init__(**options)
        self.display = display

    def screenshot(
        self, context: BetaToolsetCallContext, input: BetaComputerScreenshotInput
    ) -> BetaScreenshotResult:
        data = self.display.png_base64()
        return BetaScreenshotResult(data=data, media_type="image/png")

    def cursor_position(
        self, context: BetaToolsetCallContext, input: BetaComputerCursorPositionInput
    ) -> BetaComputerCursorPositionResult:
        x, y = self.display.cursor()
        return BetaComputerCursorPositionResult(x=x, y=y)
```